**Decision guide: does the TeamCity CLI plugin fit the task?**

A team that wants Claude to work with its build system can check the TeamCity CLI plugin, an entry in the Claude plugin marketplace on claude.com, against three questions.

*Is the system TeamCity?* The plugin is an agent skill, an added capability for Claude, and its stated purpose is interacting with TeamCity CI/CD (continuous integration and continuous delivery). The listing names no other build system.

*Does the route of access suit the team?* The skill reaches TeamCity by using the `teamcity` CLI, a command-line interface, and the plugin takes its name from that tool.

*Is the task among those that the listing names?* In the listing's words, the plugin "Enables Claude to explore builds, view logs, start jobs, manage queues, agents, and more." Common needs map onto those claims as follows.

| What the team wants Claude to do | Capability named in the listing |
|---|---|
| Look through TeamCity builds | Explore builds |
| Read what TeamCity logged | View logs |
| Set a job running | Start jobs |
| Handle the work waiting in line | Manage queues |
| Handle TeamCity's agents | Manage agents |

A task outside the table is not necessarily excluded, because the listing ends with "and more" without spelling out the remaining tasks. For those cases, the marketplace page for TeamCity CLI carries a "View source" link to the plugin's source.